**An archive inherited from a shared drive**

Months ago, someone at a freight-forwarding company downloaded self-hosted Claude Managed Agents. Now a new hire, asked to prototype a shipment-tracking agent, unpacks that copy and starts the Docker Compose quickstart. The unpacked folder has no `compose` directory, and he considers writing the missing files himself.

The missing directory is a version signal. An archive without `compose` holds an earlier release, and the quickstart's commands don't match that release. The fix is to ask the company's Anthropic account team for the current release and run the quickstart from that archive.

If the company already has a deployment running on the older release, moving it forward is a separate task. For that, the team follows the guide titled "Upgrade self-hosted Claude Managed Agents."